Rosa organises a regional pottery fair, and her exhibitor sign-up sheet is full of handwritten addresses she has typed in herself. Some look misspelled, a few seem to be throwaway accounts, and several belong to a shared office inbox instead of a person. She wants to sort them out while she works with Claude.

MailProbe, a plugin listed in the Claude marketplace, addresses this kind of problem. Its listing says that it verifies email addresses in real time from the user's assistant. The listing names what the check covers: deliverability, which is whether mail can reach the address; disposable addresses; role addresses; and typo fixes. Those match Rosa's three worries and her basic question of whether the mail will arrive. To get the plugin, she opens its marketplace page and uses the "Add to Claude" button.